**Where do I import the refusal fallback classes from in the Anthropic PHP SDK?**

Both are in the `Anthropic\Lib\Middleware` namespace:

```php
use Anthropic\Lib\Middleware\RefusalFallbackMiddleware;
use Anthropic\Lib\Middleware\BetaFallbackState;
```

`RefusalFallbackMiddleware` is the piece that retries refused `->beta->messages` calls on a fallback Claude model, for providers that have no server-side fallback support. You hand it to the client under the `middleware` key of `requestOptions`. `BetaFallbackState` is its companion: you create one per conversation and pass it under the `fallbackState` key of `requestOptions`. If you write fully qualified names instead of `use` statements, the same `Anthropic\Lib\Middleware` prefix applies to each class.